A developer of a beekeeping advice app sees `model_binding_mismatch` whenever traffic moves to a backup Claude model, and starts rewriting the stored chat: shortening old turns, tidying tool results, trying a summary. None of it helps.

`model_binding_mismatch` comes from the model check of preserved thinking on the Claude API: the model now handling the conversation cannot read the `thinking` blocks that another model produced. The history was not edited, so changing the history does not fix it.

The correct handling is to send the same `messages` to every model in the route. There is one exception: when a model rejects `role: "system"` messages, leave those out of the requests to that model. What remains is a routing choice. Pin the conversation to the model that produced the thinking, or accept that the older model's turns run without the newer reasoning.